Priya supports a team of data engineers who use Claude Code. When one of them reports odd behavior, she has to ask which model they were on, which release they ran, and where the conversation log lives. Half the replies are guesses.

A Claude Code status line fixes this. It is a bar at the bottom of Claude Code that runs a shell script, passes it session JSON on stdin, and shows whatever the script prints. That JSON carries `model.id` and `model.display_name` for the current model, `version` for the Claude Code version, `session_id` for the unique session identifier, `transcript_path` for the conversation transcript file, and `output_style.name` for the current output style.

```bash
#!/bin/bash
jq -r '"\(.model.display_name) (\(.model.id)) v\(.version) style:\(.output_style.name)",
       "\(.session_id) \(.transcript_path)"'
```

Priya has each engineer save this as `~/.claude/statusline.sh` and point `statusLine.command` in `~/.claude/settings.json` at it, with `type` set to `"command"`.